**Q: I've been going back and forth on this: should our agent run fully on its own, or ask a person before every action?**

Neither extreme is what Anthropic recommends. Its November 2025 article "Building AI agents for startups" says to keep humans in the loop where it matters, noting that "Autonomy is powerful, but some decisions require human judgment." In design terms, that means building agents that flag specific situations for approval, rather than agents that proceed automatically on everything or on nothing. The agent carries on alone elsewhere and stops for a person in the situations you have singled out. The article lists this among the capabilities to incorporate from the start when pursuing larger agent challenges.